Match reports for an amateur football league come from a Makefile target that turns score sheets into short write-ups. Its maintainer likes command-line tools and wonders whether the `ant` CLI can send these prompts to Claude through the league's AWS account.

The answer depends on which of Amazon Bedrock's two endpoints he means. The `bedrock-mantle` endpoint serves Claude in Amazon Bedrock through the Messages API, and the `ant` CLI doesn't sign requests for it. To call `bedrock-mantle`, the Makefile target has to use cURL, which signs with its `--aws-sigv4` option, or run a small program built on the SDK, such as a Python script with the `AnthropicBedrockMantle` client.

The other endpoint, `bedrock-runtime`, hosts the `InvokeModel` and `Converse` APIs. That one can be called from the CLI, so the limitation applies to `bedrock-mantle` specifically.